A consistency proof request is how a verifier of the Access Transparency transparency log (beta, Compliance API) obtains the latest checkpoint on every run except the first. You request the proof from the tree size you saved, and the response delivers both the proof and the newest checkpoint, which is the log's signed commitment to all entries so far. Only the initial run fetches the checkpoint from the checkpoint endpoint.